**Accuracy of the random baseline**

The random classifier baseline in the Claude Cookbook guide "Classification with Claude" (May 19, 2024) picks one of 10 insurance support ticket categories at random for each ticket. Guessing among 10 categories is expected to reach roughly 10% accuracy. The sample run printed in the guide came out somewhat above that expectation: it scored an accuracy of 0.16 on the 68 test examples. The roughly 10% figure is the expected chance level, and 0.16 is the outcome of that one run.